Echoing the text of a Claude API reply with the Anthropic PHP SDK comes down to two lines after the request returns. The first line picks a block out of the message's `content` by testing each block's class with `instanceof`. The second reads `text` with `?->`, so that a missing match produces no property access on `null`. The class being tested for is `\Anthropic\Messages\TextBlock`.

```php
// $message is the result of $client->messages->create(...)
$textBlock = array_find($message->content, static fn ($block): bool => $block instanceof \Anthropic\Messages\TextBlock);
echo $textBlock?->text;
```